**Q: We have a discount in place already. My plan was to get Claude running on Google Cloud this week and sort out the discount afterward. Any problem with that?**

Yes, the order matters. Discounts can't be applied to past usage of Claude Models on Google Cloud (Anthropic managed), so anything you use before the discount is sorted out can't be discounted later.

If you have an existing discount, contact your Anthropic or Google Cloud account representative before you start the setup. Keep in mind that usage during setup is billed as well, including test requests and Claude Code prompts, and those charges go through Google Cloud Marketplace onto your Google Cloud bill.